Exit status 1 together with a usage line means the Python client from the 2026-07-28 Model Context Protocol (MCP) client tutorial was started without being told which server to launch. The client takes the server's start command, plus any arguments, from its own command line, and `main()` hands that list to the `connect_to_server` method. The correct form of the invocation is `uv run client.py <server_command> [args...]`.

```python
await client.connect_to_server(sys.argv[1:])
```

```bash
uv run client.py <server_command> [args...]
```